# Upgrade checklist: Claude Code context settings that depend on version

Three keys in Claude Code's `settings.json` behave differently depending on the installed version. Check each one after upgrading.

| Key | Version boundary | What to know |
| :- | :- | :- |
| `taskOutputMaxChars` | v2.1.277 | Removed |
| `precomputeCompactionEnabled` | v2.1.219 until v2.1.283 | Default was `false` in that range |
| `idleCompaction` | v2.1.290 | Ignored by earlier versions |

**Is `taskOutputMaxChars` still in your file?** Through v2.1.276, it set how many characters of a background task's output reached Claude inline when Claude read the task with the `TaskOutput` tool. The key and the tool were both removed in v2.1.277. Setting it does nothing on current versions, where Claude uses `Read` on the task's output file.

**Were you relying on precompute compaction being off?** This feature writes a conversation summary in the background ahead of automatic compaction, and each summary counts toward usage. The Boolean `precomputeCompactionEnabled`, valid in any settings file, is now unset by default, which leaves the feature on for Pro, Max, Ultra, and Team plans wherever it is available. That means interactive terminal sessions, background sessions, and the desktop app's local, SSH, and WSL sessions, and it depends on feature-flag fetching. Keeping the old behavior takes an explicit value:

```json
{
  "precomputeCompactionEnabled": false
}
```

That value also disables idle compaction in the VS Code chat panel and the desktop app.

**Do you want only idle compaction off?** Idle compaction summarizes a long conversation you have stepped away from. For VS Code or desktop app sessions, add `"idleCompaction": false` to `~/.claude/settings.json` on the machine or WSL distribution that runs the session, or to another settings file.